**We have two years of tool-loop code that never sets `status`. Do those results need rewriting now that the field exists?**

They can stay as they are. The Claude API reads a `tool_result` block that has neither `status` nor `is_error` as `status: "completed"`, meaning that the call has ended. Your error path is covered too, because `is_error: true` and `status: "failed"` mean the same thing.

Take care when old and new code touch the same block. The two fields can't appear together in one `tool_result`, whatever their values are. If a shared helper adds `is_error` to every block, skip it for blocks that carry a `status`:

```json
{
  "type": "tool_result",
  "tool_use_id": "toolu_01",
  "content": "Package not found.",
  "status": "failed"
}
```